**Stack's deployed, but I can't see where I'm supposed to click "Test setup". The organization id came from the platform company we use Claude through.**

You don't click it. When another company supplies the `OrganizationId` for an Enterprise Frontier Safeguards (EFS) bucket in your Amazon S3 account, that company registers the bucket and presses "Test setup". Your part has three steps:

1. Before deploying, send the company your AWS account ID, the bucket's name and the AWS region.
2. Append `UserProfileId=<your user profile ID>` to the `aws cloudformation deploy` command. The company has that ID.
3. After deploying, tell the company that it's done.

Wherever the template's comments mention the Claude Console or direct you to Anthropic, go to that company instead.